Commercial leasing pipeline insights can be reached through a conversation with Claude when leasing data held in Yardi Deal Manager is connected to it. The Claude marketplace lists a plugin for this purpose, described with the line "Surface commercial leasing pipeline insights from Yardi Deal Manager". That plugin carries the same name as the product whose data it connects: Yardi Deal Manager.